Inside a language school's billing script sits one constant: reused prompt text costs a tenth of the input price. After the school adds newer Claude models, the script's estimates run high for some of them.

Under prompt caching on the Claude API, cache hits and refreshes (reads of an already cached prefix) are priced by one of three multipliers of the base input price:

- **0.025x**, the lowest: Claude Fable 5.2, Claude Mythos 5.2, Claude Fable 5.1 and Claude Mythos 5.1. The Mythos models have limited availability.
- **0.05x**: Claude Opus 5.6, Claude Opus 5.5, Claude Sonnet 5.6 and Claude Sonnet 5.5.
- **0.1x**, the standard: every other model, including Claude Fable 5, Mythos 5, Opus 5, Sonnet 5 and the Haiku models.

The fix is a lookup keyed by exact model version, since Fable 5 and Fable 5.1 share a family name but not a multiplier.